With three dynamic workflow runs open in a Claude Managed Agents session, how does a client learn which ones the spending cap has paused and when each starts again? Each run that the budget pauses reports for itself, once on pausing and once on resuming, so three paused runs produce three pause signals. The pause appears as `workflow_run.status_idle`, and the return to work appears as `workflow_run.status_running`.